**Server-side fallback is a thread-wide decision**

Server-side fallback, in which a fallback model can answer in place of the model you requested, is available with message threads on the Claude API. Message threads are a beta feature (`message-threads-2026-08-12`) that stores a conversation between requests. You request fallback with the `fallbacks` parameter, and you make the choice at the create request: either every request of the thread includes `fallbacks`, or none does. The commitment covers the presence of the parameter only. What you put in it can differ from one request to the next.